**Why a memory store request can return 400**

A 400 response from a Claude Managed Agents (beta) path under `/v1/memory_stores/...`, which is where the memory version endpoints also sit, can come from sending two beta headers at once. Calls for agents, environments, sessions, vaults, deployments and deployment runs use `managed-agents-2026-04-01`. Memory stores have their own value, and combining the two on a memory store request fails. The fix is to drop the general header and send only the memory one:

```
anthropic-beta: agent-memory-2026-07-22
```